A developer at a recruiting startup has cloned a sample project that researches a person online and produces a one-page resume as a Word file. She wants to find the instructions that teach Claude how to handle Word documents, and to know what they cover and whether she can reuse them.

The project is the resume-generator demo in Anthropic's GitHub repository anthropics/claude-agent-sdk-demos, and the instructions are the docx skill, stored at:

```
resume-generator/.claude/skills/docx/SKILL.md
```

The skill covers creating, editing and analyzing `.docx` files. It supports tracked changes, comments, formatting preservation and text extraction, and its description says it applies when Claude creates new documents, modifies content, works with tracked changes or adds comments. On reuse, the license field reads "Proprietary. LICENSE.txt has complete terms", so she needs to read LICENSE.txt for the full terms.